**Q: What is Zoom Whiteboard for Claude?**

Zoom Whiteboard for Claude is a plugin listed in the Claude marketplace on claude.com. Its one-line description reads: "Create and manage AI-powered whiteboards in Zoom directly from Claude." The whiteboards are Zoom whiteboards, and the person working with them gives the requests from inside a Claude conversation. The listing names two kinds of work, creating new whiteboards and managing ones that exist, and it shows an "Add to Claude" link for adding the plugin. The plugin exposes its functions as a set of named tools, such as `create_a_whiteboard` and `list_whiteboards`.